Checking a pull request (a proposed code change awaiting review) for weak error handling or performance problems is one task a user can bring to Claude. The marketplace listing that shows this task, under the label Code Review, belongs to the Engineering plugin. Its sample request reads: "Review this pull request and flag potential issues with error handling and performance".